The tunnel's page, opened from **Organization settings > Tunnels** in claude.ai, has a **Connect tokens** section where an Owner (Owner or Primary Owner) creates new tokens after a leak on a Claude Enterprise MCP tunnel. One is created for each cluster or host that used the leaked connect token. The Owner passes each token along through your secrets manager, and the engineer who runs the tunnel stack deploys it.